**Doing some cleanup and I'd like to drop the trailing slash from the `issuer` in our authorization server metadata. We already have customers on auto-connect for our Claude connector. Harmless?**

Leave it as it is. Once your authorization server supports Enterprise Managed Auth (auto-connect, on Claude Team and Enterprise plans), don't change its `issuer` value, and that includes adding or removing a trailing slash.

A change stops Claude-issued sign-ins for customers who are already set up. Those are the sign-ins in which Claude itself issues and signs the identity assertion, under an issuer URL that belongs to the customer's Claude organization. Treat `https://auth.example.com` and `https://auth.example.com/` as different values, and keep publishing the one that you started with.